**Is 2.8 characters per token an official constant?**

*I keep seeing "1 token per 2.8 characters" in Claude cost math for legal documents. Can I hard-code that for all my text?*

Treat it as one measurement. Anthropic ran its example summarization prompt on a single sample sublease agreement, and that request used about 105,000 input tokens on both Claude Opus 5.5 and Claude Haiku 5.5. That worked out to about 1 token per 2.8 characters. The cost estimate for legal summarization then applies the rate to a 300,000-character agreement and lists 108,000 input tokens. The figure was measured on those two models, and token counts on Claude Opus 5.6 can differ. For numbers you can budget against, summarize a few of your own documents and use the token counts of those responses.